**Keeping the records that later skills need when a window narrows**

Later skills in Claude for Manufacturing depend on open commitments and reference history, so a narrower date window must not drop them. Records are therefore sorted into three kinds. Activity records follow the window, open commitments are retained according to their status, and reference history is retained through a lookback. For every tab, the report states the kind that governed its scope. The definitions live under *Date windows by entity* in `reference/join-keys.md`, and the skill that applies them is data-consolidate.